**Writing an error handler: which status goes with "not allowed to use this endpoint"?**

I'm classifying Claude API failures from code in a `limited` cloud sandbox (Claude Managed Agents, beta). I hard-coded 400 for this message. Safe?

**Answer:** Handle both 400 and 403. The message starts the same way in each case:

```
Requests sent from a sandbox with restricted network access are not allowed to use this endpoint.
```

Requests that create or update a vault or a vault credential receive it with status 403. The other restricted calls that fail with 400 receive it with status 400, apart from fallback credit redemption and `mcp_oauth` credential validation, which have their own messages. Match on the start of the text, since more may follow. Either way, move the call out of the sandbox.